If a Claude plugin's page labels a connector Runs in each session, or shows it separately from the rest of the plugin's connectors, that entry doesn't work by contacting a service over the internet. It starts a program on a machine instead, which may be your computer or one in the cloud. Claude calls this a local connector, and it is worth checking for before you add the plugin, since it executes code.